**Thinking `display`: four values and their effect on update blocks**

The thinking `display` setting in the Claude API controls what appears inside a progress update, the `thinking` block holding Claude's note between tool calls on supported models such as Claude Mythos 5.2.

- `"omitted"` leaves the block empty and is the default on these models.
- `"updates"` returns the text and needs the `thinking-display-updates-2026-08-18` beta.
- `"summarized"` returns text, with nothing separating it from reasoning.
- `"titles"` returns one thinking title at most.

An individual update block can still be empty under any of the four.